Priya leads a backend team and has just rewritten the review guidelines in her repository's `REVIEW.md` file. To judge the rewrite, she has been reopening old pull requests one by one and noting in a spreadsheet whether Claude's review comments seem sharper than before. The work is slow, and she doubts her own impressions.

Claude Code has a command for this job. Version 2.1.347 (December 14, 2026) added `/eval-builder`, which tests the `/code-review` command on your past pull requests and lets you see whether a change to `REVIEW.md` helps. Priya starts it inside a Claude Code session:

```
/eval-builder
```

The command was released in beta on paid Claude plans, so she should confirm that she has a paid plan. Running `claude --version` tells her whether her installed version is 2.1.347 or later.